**Q: Where do I tell Claude Code how our repo works so I don't have to repeat it every time?**

Write it in the project's `CLAUDE.md` file. It holds project-specific instructions that shape how Claude works in that repository, and Claude Code loads it into context at session start, so the information is there from the beginning of each session. Good content for it includes your team's conventions, the commands people commonly run, and architectural context about how the codebase is organized. Keep in mind that Claude reads `CLAUDE.md` as guidance. Claude Code doesn't enforce it, so anything that must always hold belongs in permissions or hooks in `settings.json`.